Questions about the marathon route worked all weekend, then began failing on Monday. The race organiser's Java app had uploaded the runner's guide to Claude with a short lifetime, saved its ID in configuration, and kept building messages around that ID after race day.

The failure is expected behaviour in the Claude Files API: a message that references an expired file fails. The guide was uploaded with `expiresInSeconds`, which sets when a file expires, and the app still passed its ID to a document block afterwards.

```java
DocumentBlockParam doc = DocumentBlockParam.builder()
    .fileSource(meta.id())
    .build();
```

Because the expiry can't be changed later, the fix is to upload the guide again through `client.files().upload(...)` and reference the new `meta.id()`. Checking `expiresAt()` on the returned `FileMetadata` shows when a file lapses. These calls need no beta header on Java SDK 2.56.0 or later. Expiry is not a guaranteed-deletion control.